A vice president who last wrote software early in his career keeps putting small tool ideas into the development queue and watching them wait. He wonders whether people like him ever build such things themselves.

At TELUS they did, according to Anthropic's customer story. The Canadian communications technology company holds an "everyone should be a builder" philosophy, and the story says Claude turned it from aspiration into reality. Previously, team members with breakthrough ideas often hit technical barriers that needed months of support from development teams; with Claude, innovation happened in real time. Senior leaders who had not written code in decades created Slack applications that streamlined daily operations, and some of those apps even included dad jokes. Justin Watts, Distinguished Engineer at TELUS, said customers benefit from improved products and services when every team member can innovate.